A client stops the agent mid-turn, sees the session go idle with `end_turn`, and marks the job complete. In Claude Managed Agents (beta) that conclusion is wrong, because the client's own interrupt produced the idle. For sessions with workflow runs, which execute multi-agent programs that the agent writes, completion needs all runs ended plus an `end_turn` idle that you didn't cause. After interrupting, the first idle eligible to count is one that follows your next `user.message` or `user.define_outcome`.